**Q: What does "progressive disclosure" mean for Agent Skills in the Claude API, and where does listing Skills fit in?**

Progressive disclosure means Claude learns about a Skill in stages. The first stage involves metadata only: a Skill's name and its description. That is the information the Skills API returns when you list Skills, for example with this Python SDK call:

```python
skills = client.skills.list(source="anthropic")
```

At startup, Claude loads that metadata to work out which Skills it has available. The full instructions of each Skill stay unloaded at this point. So Claude can know that a PowerPoint Skill exists, and what it is for, without having read its detailed instructions. Those are loaded at the second level, once Claude determines that the Skill is relevant to the task.